Nonprofit admins who want to know whether a given step concerns Team, Enterprise or both plans get that label at each step of Anthropic's live walkthrough of a Claude Academy tutorial. The tutorial is named "Claude for Nonprofits: Data handling and your AI use policy". The walkthrough itself is the on-demand webinar "Claude for Nonprofits: An Admin's Guide to Data Handling and AI Policy".